**Bookkeeping once the replacement thread exists**

*Q: The create request built from my compaction summary succeeded. My app still has the old thread's IDs and the full transcript. Which do I use for the next turn and for error recovery?*

Switch both to the new thread. After restarting a Claude message thread from a threshold compaction summary (beta), send your next continue request from the `id` of the new thread's first response. Your working copy of the conversation now starts at the `assistant` message that contains the `compaction` block, not at the original first message. If a later request returns a 404 error and you need to replay the conversation, replay from that `assistant` message onward, keeping the `compact_20260112` edit and both beta headers on the request.